**Q: Inference hooks in Claude Enterprise: how do requests get to the security server?**

They travel over a signed WebSocket connection. Once an organization turns on inference hooks, every inference request routes through that connection to a security server. An inference request is a request for the model to generate a response, and the security server is the system that returns an allow or deny verdict on the content. The routing depends on the organization having enabled the feature, and from then on it applies to each request. Anthropic released inference hooks, its inline data loss prevention feature, in beta for Claude Enterprise customers on August 5, 2026.